**Q: When Claude "calls a tool," whose machine does the work happen on?**

That depends on the kind of tool, and Claude Platform has two kinds. For a client tool, the work happens in your application: Claude returns a structured call, your code executes it, and you send back a `tool_result`. For a server tool, Anthropic executes the call on its own infrastructure.

Your own `get_weather` function is a client tool, and so are `bash` and `text_editor`. Web search (`web_search`) is a server tool. With server tools you normally see results directly and handle no execution. The exception is a server tool that Claude calls in the same group of parallel tool calls as one of your client tools.